Extracting code at the symbol level and editing it with precision are two key features of the Serena plugin for Claude, and the Claude plugin marketplace listing gives tool names for each. For extraction, it names these:

```
find_symbol
find_referencing_symbols
```

For precision editing, it names this operation:

```
insert_after_symbol
```

All three are presented as examples of what the Serena MCP server includes, so they are not stated to be its complete toolset.